**Q: My understanding is that the Paddle plugin for Claude can actually change a customer's subscription, and does more than look things up. Correct?**

Correct, going by the Paddle listing on the Claude marketplace. It says that an agent connected to the Paddle MCP server, a remote, hosted server reached over HTTPS, can process four kinds of subscription change: upgrades, downgrades, pauses, and cancellations. Those are actions taken in the Paddle account. The listing also names related billing work: the agent can investigate failed payments and resolve billing issues. A user could, for example, ask it to look into why a customer's payment failed, or to pause that customer's subscription.